A developer inherits an HR onboarding chatbot built on the Claude API. Its prompts are scattered over several files, and she has started a spreadsheet to track by hand which instructions and request settings look left over from an earlier Claude model.

Claude Code already has a tool for this. The Claude API skill that ships with Claude Code includes a `prompt-audit` command. It reads a project's prompts and its request code, then reports what was written for a different model. She starts Claude Code and runs the command:

```text
$ claude
> /claude-api prompt-audit
```

The command returns a list of findings and proposed edits, which replaces the spreadsheet. It suits both her first pass through the inherited project and any later model change.